A disclaimer footer belongs on a differentiated math teacher plan whenever Claude had to ground the lesson in standards from best knowledge alone. That happens when the Learning Commons Knowledge Graph, a connector supplying state academic standards and their progressions, is not connected. If it is connected, Claude is directed to the Math part of the file `references/learning-commons-kg.md` instead. Both paths are set out in the math reference of the `k12-lesson-differentiation` skill in Anthropic's k12-teacher-skills repository.